**Does the private key ever reach Anthropic?**

It does not when an MCP tunnel's CA and server certificate are generated by the stack in your own environment: the private key remains there, and Anthropic gets just the CA's public certificate. Protecting the keys and renewing the server certificate ahead of expiry are still your responsibilities. This behavior belongs to programmatic access, the Workload Identity Federation mode of MCP tunnels, in research preview on Claude Platform.